**Our admin added the company plugin to everyone's claude.ai account. Will it also show up when I run Claude Code in my terminal, or is that a separate install?**

It can show up without a separate install, under certain conditions. A plugin on your claude.ai account reaches Claude Code as a synced plugin, meaning one that comes from your account. That happens in Cowork, and in terminal sessions where you sign in with your claude.ai account on Claude Code v2.1.273 or later. So check both your version and how you sign in. If your terminal sessions don't sync from a claude.ai account, this route won't cover you, and your Team or Enterprise organization should use Claude Code managed settings, which install the plugin on your machine.